A security engineer at a software company has been asked to build an inventory. His manager wants to see which Cowork sessions employees started in a browser or on a phone, before anyone reads what was said in them. He needs a list first.

Anthropic's Compliance API has an endpoint for this. For Claude Enterprise organizations, in beta as of August 3, 2026, this request lists Cowork sessions started on claude.ai web or mobile:

```
GET /v1/compliance/apps/sessions/remote
```

The endpoint does the listing. Reading the content of a single session is a separate call, `GET /v1/compliance/apps/sessions/remote/{session_id}/messages`, which returns one transcript. For his inventory, the engineer calls the list endpoint, authenticating with his organization's existing Compliance Access Key and the `read:compliance_user_data` scope.